**Q: We turned on Enable Claude Tag in Slack, and Claude still says "Claude Tag has been turned off for your Claude organization." We did run a trial a while back, if that matters. What now?**

It may matter. Check which Claude organization the Slack workspace is paired to, because it could be the trial organization and not the main one. An Owner in the wrong organization can revoke the pairing so that you can pair the workspace to the right one. Revoking deletes the workspace's Claude data, and the deletion can't be undone. If the workspace is paired to the right organization, its switch is on, and the message still appears, contact your account team to confirm that Claude Tag is enabled for that organization.